Amara copied a short model name from a teammate's notes into her Agent SDK script. It works on his machine, but hers reports that the value "is not a recognized model id".

Claude Code's model picker shows what she can use. Running the command with no argument opens a list of the models available to her account:

```text
/model
```

She then passes the alias or ID displayed there.

If the teammate's alias is one that only a newer Claude Code version supports, she has two options: pass the model's full ID instead of the alias, or update from her shell:

```bash
claude update
```

The full ID isn't a guaranteed way around updating. The server can still require a minimum Claude Code version for that model, which produces the separate "Claude Code does not support this model" error.